Marisol runs a small landscaping business and spends her evenings clicking through billing screens to see who has paid and who still owes her. She already uses Claude and wonders whether she could ask about her billing in ordinary sentences.

The Claude marketplace on claude.com lists Zoho Invoice as a plugin, and its page has an "Add to Claude" button. According to that listing, the Zoho Invoice MCP Server lets AI assistants manage invoices, payments and billing data using natural language. Natural language here means everyday wording, such as a typed request. If Marisol's records are in Zoho Invoice, she can open the Zoho Invoice page in the marketplace and choose "Add to Claude". The listing names invoices, payments and billing data as what an assistant can then manage.